**Fix bugs (Claude Tag use case)**

"Fix bugs" is an engineering use case of Claude Tag, which is Claude in Slack, mentioned as `@Claude`. Claude reproduces the bug, opens a draft pull request (PR) and follows CI until it is green. The channel must have a GitHub connection, meaning that an admin has linked GitHub for it. Datadog and Sentry are optional connections for this use case.